**Q: New to connectors. When a user asks Claude for an export from my product, do I stuff the file contents into the tool's response?**

No. In a download, your MCP tool's result says where the file is, and Anthropic's servers get it from there. Add one download target per file to the `downloads` array in `_meta["io.modelcontextprotocol/files"]`. A target is an object with the file's `name`, `mimeType`, `size`, `url`, and related fields.

Describe the file in `content` as well, for example "Offering q3-orders.csv for download." If the result has `structuredContent`, describe the file in that field too.

Downloads use the experimental File Uploads and Downloads extension and need MCP revision 2026-07-28. The connector must be linked to a Connectors Directory listing. Otherwise Claude removes files from tool results, and your server receives no error.